A gym franchise gives each region its own workspace for a class-booking assistant. When a member switches from a northern gym to a southern one mid-chat, the conversation continues under the other workspace, and the developer's check on whether the prompt stayed stable stops giving answers.

The check is cache diagnostics on the Claude Messages API. It compares a new request with a stored fingerprint of the request named by `previous_message_id`, and fingerprints are scoped to one organization and workspace. If the earlier request ran in a different organization or workspace, the response contains:

```json
"diagnostics": {"cache_miss_reason": {"type": "previous_message_not_found"}}
```

That result means no comparison was produced, not that the prompt changed. To get a real comparison, both requests must run in the same organization and workspace, include the `diagnostics` object, and be close together in time.